**Q: Checking my understanding of the Small Business plugin's house style: dollar amounts and dates in a table column go in the monospace font, and the heading font stays out of paragraphs. Correct?**

Yes on both counts. The artifact style guide in Anthropic's Small Business plugin assigns three type roles, each tied to a CSS custom property:

- `--font-display` is for page titles and section headers only. It is set at weight 600 with `text-wrap: balance`, and it is never used for body copy.
- `--font-body` is for everything read as prose.
- `--font-mono` is for every number that sits in a column, which covers currency, counts and dates in a table.

One detail to add: the guide says to pair the mono font with `font-variant-numeric: tabular-nums`.